An automation engineer connects several Model Context Protocol (MCP) implementations to one workflow. Each labels its tools differently: some use dashes, some use underscores, and capitalization varies. His scripts keep calling tools by slightly wrong names, and his reference sheet is hard to maintain.

SEP-986, "Specify Format for Tool Names", created on 2025-07-16, was written for this problem. At that time MCP had no standard format for tool names, so implementations adopted different separators, casing and character sets. The proposal noted that the inconsistency could lead to confusion, errors in tool invocation, and difficulties in documentation and automation. Its answer was to standardize the allowed characters and the length of a name.

SEP-986 has Final status and is kept as a historical record, so the engineer should take today's rules from the current MCP specification and its changelog.